`client.files.upload` in the Anthropic Ruby SDK sends a file to the Claude Files API and returns an object whose `id` identifies the uploaded file. For a file on disk, load Ruby's `pathname` library, wrap the path in `Pathname(...)`, and pass it inside an `Anthropic::FilePart` together with its content type.

```ruby
require "pathname"

file = client.files.upload(
  file: Anthropic::FilePart.new(Pathname("report.pdf"), content_type: "application/pdf")
)
```

Afterwards `file.id` is the value to use when a message refers to the PDF. The Files API is out of beta; this call needs SDK 1.64.0 or later and no beta header.